The 8 MiB refusal rule belongs on any troubleshooting list for Model Context Protocol (MCP) tools in self-hosted Claude Managed Agents. Your server turns away a response from an MCP server (a service that gives agents tools) once it exceeds 8 MiB, and the model reads an error where the tool's result would have been. Size is one possible explanation for such an error, so check how much data the MCP server sent for that call.